**Always ask for MCP tools**

**Always ask** is a per-tool choice that users make on an MCP server's page in Claude Desktop on 3P, version 20.12914.0 or later, where Auto mode is available. It applies to a tool with no `toolPolicy` entry from the administrator. Once it's set, Claude requests approval before each call to that tool, and this holds in Auto mode and in bypass permissions mode too. If a scheduled run calls the tool, the run waits for the user, unless the user has allowed the tool for that task.